# Design note: three waiting points when offering EFS on AWS or Google Cloud

A project plan for offering Enterprise Frontier Safeguards (EFS) to customers on Claude Platform on AWS or Claude Models on Google Cloud (Anthropic managed) has to put certain conversations with Anthropic ahead of certain build tasks. This note lists them.

## One task to leave out

An access request has no place in the plan. On these two platforms, an approved company doesn't need to request access to EFS. The work opens with an admin accepting the terms, and contact with the Anthropic account team comes next.

## Tasks that wait on the account team

| Task | What comes first | When it applies |
| --- | --- | --- |
| The remaining setup steps | The account team confirms that the organization can offer EFS to its customers. | Always |
| Creating any user profile | The company asks the account team about using a single profile. | When one user profile is meant to cover the whole application |
| The customer creating anything | The company asks the account team for the steps. | When a customer will use its own bucket and key |

The first row has two parts. The remaining steps come from the account team, so the company asks for them once the terms are accepted. Having the steps in hand isn't the signal to begin, because work starts only after the team's confirmation.

The second row concerns user profiles, which are part of onboarding a customer to EFS. A company that wants one profile for its entire application raises this while it has created none at all.

The third row reaches outside the company. The person who must wait is the customer, so whoever manages that relationship should ask the customer to hold off on both the bucket and the key until the steps arrive.